Changing which models developers are allowed to use in Claude Code, or what their default settings are, can be done from one central place. An administrator writes the managed settings a single time on the server, each client picks up the policy when it signs in, and enforcement happens on every request. The server doing the distributing and enforcing is Anthropic's Claude apps gateway.